**Q: Just created a version of my custom Agent Skill. How do I make a Messages call run exactly that one, in Python?**

A: Take the `id` from the object that `client.skills.versions.create` returned and set it as `version` in the `container` parameter. Skills require the code execution tool, so include it too:

```python
response = client.messages.create(
    model="claude-opus-5-6",
    max_tokens=4096,
    container={
        "skills": [
            {
                "type": "custom",
                "skill_id": "skill_01AbCdEfGhIjKlMnOpQrStUv",
                "version": new_version.id,
            }
        ]
    },
    messages=[{"role": "user", "content": "Use updated Skill"}],
    tools=[{"type": "code_execution_20250825", "name": "code_execution"}],
)
```

Here `new_version` is the create-version response from the Claude API. Replacing `new_version.id` with `"latest"` selects the newest version instead, so an upload by anyone in the workspace immediately changes what the request runs. Pin the ID for production and use `"latest"` while developing.